**Q: My app has several callback URLs. Which one goes in the Linked billing token request, and how long is the code good for?**

Use the `redirect_uri` from your pushed authorization request, the back-end call that started this approval. The code expires after 5 minutes, so exchange it at once. In Linked billing (beta), the exchange is a JSON POST over HTTP to `https://auth.claude.com/v1/oauth/token`, and no SDK covers that host. The body, as a Python dictionary:

```python
{
    "grant_type": "authorization_code",
    "code": params["code"],
    "code_verifier": code_verifier,
    "redirect_uri": "https://app.example.com/claude/billing/callback",
    "client_id": "clid_01ABcDeFgHiJkLmNoPqRsTuV",
    "client_assertion_type": "urn:ietf:params:oauth:client-assertion-type:jwt-bearer",
    "client_assertion": assertion_file.read_text().strip(),
}
```

Here `params` holds the callback's parameters, `code_verifier` is the PKCE secret you stored when the approval began, and `assertion_file` is the file holding your client assertion. A wrong redirect URI returns `invalid_grant` and uses up the code.